After bringing his context over from another AI assistant, Felix, a sales engineer, notices an uneven result. Claude kept his product lines and his demo schedule, but his dog's name and favorite hiking trails are missing. He suspects he pasted the text incorrectly.

The pattern fits how Claude's memory is built. It is designed to focus on work-related topics so that Claude is a more effective collaborator, and as a result Claude may not retain imported personal details unrelated to work. Memory imports are also experimental, so other items can be missed too.

If Felix wants a specific detail in memory, he can add it himself. In the new memory experience he goes to Settings > Your Claude and selects "Open" next to Claude's memory (Settings > Memory in the older Settings layout), then types it in the "Tell Claude what to change" box. Asking Claude in chat is the other route.